Pattern 19, "Derived obstruction vs base obstruction", is a check from the verifier patterns file in Anthropic's math-olympiad plugin. It is triggered when the same obstruction kills 3 or more independent approaches. The verifier names the object the obstruction is about and computes the disputed property on the original object, before any reduction, because the obstruction may live only in a proxy that a reduction produced. In the file's example, the phase log(2πm−θ) has det(Hessian) = 0, while the base phase nθ − t·log(n) has a Hessian with det = −1.